`MCP_PROTOCOL_NEGOTIATION=legacy` opts out of a default that Claude Code 2.1.295 introduced for claude.ai connectors. In that version, the connectors changed to negotiate MCP protocol version 2026-07-28 by default. The change applies to installs that fetch no flags.

```
MCP_PROTOCOL_NEGOTIATION=legacy
```